**Can a follow-up request on a message thread overwrite a `running` result that I sent earlier?**

It can't. On a Claude API message thread, a later request has no way to change an earlier message. That matters for async tool calls, where some situations call for replacing a `tool_result` block. One example: Claude returns an empty response to a call's first running result, you leave that response out, and then the job finishes, so the final result has to take the earlier block's place.

Make the replacement in your application's own copy of the conversation, then replay that edited conversation in a new thread.